**"Now we operate from it"**

"Monday used to be a platform we had to update. Now we operate from it." This remark on monday.com came with a second claim: that monday and Claude, used together, help the speaker's company read team capacity and make smarter allocation calls. Both statements, published by Anthropic on August 20, 2026, are from Patti Stevens, who is director of strategy at Cooke, the family-owned seafood company.